A Python application that calls Claude models numbered 4.6 or lower on Amazon Bedrock's `bedrock-runtime` endpoint should not send API version `2026-10-21`, because such requests can come back with a 400 error. The newest Anthropic Python SDK sends it by default. Staying below version 2 selects the last major release that predates it, and the install command that does so is `pip install -U "anthropic[bedrock]<2"`.